**Building a severity table for Inference hooks errors**

*I'm tagging each error type as "can stop enforcement" or "can't." Which go in which column?*

In Inference hooks for Claude Enterprise, the circuit breaker stops enforcement after sustained failures attributable to your AI security server, the endpoint that returns allow or deny verdicts. The **Recent errors** list shows seven types.

These four count toward the breaker:

- `DlpWebhookTimeoutError`
- `DlpWebhookStatusError`
- `DlpWebhookResponseError`
- `DlpWebhookDisallowedAddressError`

These three don't:

- `DlpWebhookTransportError`
- `DlpWebhookBlockedError`
- `DlpWebhookRelayError`

Add one footnote to your table. In shadow mode, where your server returns verdicts but a deny blocks nothing, none of the seven counts.